The `lib/`, `rbi/` and `sig/` directories of the Anthropic SDK for Ruby (the `anthropic` gem) each hold a version of its generated code. `lib/` is the Ruby itself with YARD docs, which Solargraph reads. `rbi/` holds Sorbet signatures, read by Sorbet and Tapioca, and `sig/` holds RBS signatures, read by Steep and ruby-lsp. No tool compares either signature set with `lib/`: `steep check` validates `sig/` on its own, and Sorbet reads `rbi/` and `examples/`. Code review is what keeps the three in agreement.